**Decision Guide: Does Anthropic's Prompt Engineering Interactive Tutorial Cover What You Need?**

The Prompt Engineering Interactive Tutorial is the second course in Anthropic's anthropics/courses repository on GitHub. Its aim is a comprehensive, step-by-step understanding of how to engineer optimal prompts within Claude.

**Check your aim against the course goals.** The tutorial fits if you want one or more of the four outcomes it names:
- mastery of the basic structure of a good prompt;
- the ability to recognize common failure modes, along with the '80/20' techniques for addressing them;
- an understanding of Claude's strengths and weaknesses;
- the ability to build strong prompts from scratch for common use cases.

**If you want a particular technique,** four of them have chapters at the Intermediate level. Keeping data apart from instructions is Chapter 4, Separating Data from Instructions. Shaping the reply is Chapter 5, Formatting Output & Speaking for Claude. Thinking step by step is Chapter 6, which the tutorial calls Precognition. Chapter 7 is Using Examples.

**If you want full prompts for a field of work,** look to Chapter 9, Building Complex Prompts (Industry Use Cases). It covers a complex chatbot prompt built from scratch and complex prompts for legal services. Financial services and coding appear there as exercises, in which you work on the complex prompts yourself.

Finding your topic in a later chapter does not change the intended route, because Anthropic designed the course to be worked through in chapter order.